The error is a 400, and it appears whenever the developer of a greenhouse sensor dashboard asks for JavaScript libraries to be present in the agent's locked-down container. He already added the npm registry to the list of permitted hosts, so the rejection looks like a bug.

It is expected behavior in Claude Managed Agents. When an environment (the reusable container template) uses `limited`, deny-by-default networking, the `packages` setting requires `allow_package_managers: true`. Listing the registry in `allowed_hosts` is not enough, and the request fails with a 400 until the flag is set. The flag defaults to `false`, so it has to be switched on:

```json
{
  "networking": {
    "type": "limited",
    "allow_package_managers": true
  }
}
```

With this setting, PyPI, npm and similar registries are permitted. The flag adds no hosts for `web_search` or `web_fetch`, which depend on `allowed_hosts`.